Priya manages a small bakery and asks Claude very different things in a single week. On Monday she wants tomorrow's weather, on Wednesday she needs a tricky pricing calculation worked through, and on Friday she wants a detailed comparison of rival bakeries. She wonders whether one setting covers everything.

Claude offers three capabilities for finding information and solving problems, and each suits a different need. Web search handles straightforward factual lookups such as the weather. Extended thinking handles complex reasoning that needs no recent information from the web, such as her math problem. Research gathers information from many sources into an in-depth report, which fits the competitor comparison.

Priya gets the best results by matching the capability to the question. For a large project, she can also combine extended thinking with research, so that Claude plans its approach thoughtfully and then gathers information comprehensively.